**How a Claude Tag Bundle's repository names are written and sorted**

Repository names that the Claude API reports for a Claude Tag Bundle match GitHub's current spelling. Their order comes from lowercasing the entries and then comparing code points. Both rules hold for the list of repositories that Claude can write to and for the list that it can only read. Those lists are the `repositories` and `read_only_repositories` arrays returned by the beta endpoint Get Bundle Repositories, `GET /v1/organizations/claude_tag/bundles/{bundle_id}/repositories`.